**Which Claude Code model to use for hard coding problems**

A refactor that cuts across much of a codebase, a stubborn bug, or an architectural decision calls for deeper reasoning. In Claude Code the model for that work is Opus, which is also the suggested place to begin for most coding, such as building features. Because it draws down quota noticeably faster, routine tasks are a good moment to move to Sonnet. The `/model` command lists the exact versions available to your account, since these change over time.